**We're an older company planning agents, and I suspect messy data will be the real obstacle. Did Canto run into that?**

It did. CEO Wain Kellum told Anthropic that a legacy company not designed agentically from the start has a meaningful data problem. At Canto, what counted as a "product" in Salesforce differed from its meaning in the finance system, and differed again in the support systems, largely because each vendor uses its own taxonomy. Canto reconciled that conflicting data so its agents on Claude could operate reliably. Kellum's warning was: "Agents can't operate reliably on data that disagrees with itself. Most AI roadmaps underestimate this work, so plan for it explicitly."